Deleting two short phrases made support tickets cheaper on Claude Opus 5 in an Anthropic evaluation. "Verify twice" produced the larger drop in cost per ticket when it was removed, and "be maximally thorough" came close behind. Both phrases belong to one class of stale prompt text: instructions left from an older model that the new model follows too literally, which cost money.